**Q: New to this. I've decided which Claude model tiers are affordable enough to test for our cost reduction. Do I need to write that decision down anywhere?**

Yes, record it in the search's pre-registration, the plan you fix before the first round of testing, which also holds your quality floor. The decision you made is the verdict of the cost-plausibility screen: which tiers stay in the model × effort grid and which move out to the above-grid extension.

Record both the verdict and its basis. For an excluded tier, the basis covers the two conditions that justify exclusion. No projection within the error band put its low-effort cost under the next tier down at medium effort, and no token-economy evidence suggested it closes that gap on your workload.